Quiz questions, results, status and attempts each have their own tool for a learner whose Kuliko study library is connected to Claude: `get_quiz_questions`, `get_quiz_results`, `get_quiz_status` and `list_quiz_attempts`. Flashcard due counts come through `get_flashcard_due_counts`, and `get_subscription` is the tool named for the subscription. These six tools appear in the Claude marketplace listing for Kuliko AI.